The **Claude's connectors** tab, under **Organization settings > Claude Tag**, turns on the first credential added for a service in every workspace and channel as soon as it is saved. This holds for Google connectors added by either route, Google sign-in or a GCP service-account key. An admin who wants narrower reach should look into where a new connector applies beforehand, meaning before signing in with Google or before saving the service-account connector.